The binder-gauntlet skill (anthropics/life-sciences repository), which validates designed protein binders, leaves five checks until last when time is short. They are A10 (pose persistence), A11 (physics-lite interface metrics), B5 (protease exposure), B6 (stability proxies) and B9 (immunogenicity). The write-up comes after them. The skill says the write-up should always leave time for topic (9) of the validation dossier, which records what was not checked and why.